**Q: Honestly, why bother giving detailed answers in the law-student setup interview? Can't I just breeze through it?**

You can, but the results will be less tailored. The `cold-start-interview` skill in Anthropic's claude-for-legal `law-student` plugin explains that every command in the plugin reads from the configuration this interview writes. A generic configuration therefore produces generic output: a default outline format, a default drill intensity, and exam forecasts "calibrated to no one's actual classes."

What changes that, according to the skill, is telling the plugin how you study: drill-me vs. explain-to-me, your subjects, your professors and what you avoid. The more specific your answers and the more materials you upload, such as outlines, graded essays and old exams, the more the outputs will match your classes.